Someone who wants to ask everyday questions about their own captured leads, about how their funnel is performing, or about how their lead capture is configured can do so through Claude with a connector from the Claude marketplace. The conversation happens in ordinary language and concerns the user's own capture operation. That connector is listed under the name Mojo — Pocket Capture.